A stream handler written only for reply text reads `delta.text`, but a summary from threshold compaction (Claude Messages API, beta `compact-2026-01-12`) arrives in a different field. Inside a Python `client.beta.messages.stream(...)` loop, the start of summarization shows up as a `content_block_start` event where `event.content_block.type == "compaction"`. The summary follows on a `content_block_delta` event:

```python
delta = event.delta
match delta.type:
    case "compaction_delta":
        print(f"Compaction complete: {len(delta.content or '')} chars")
    case "text_delta":
        print(delta.text, end="", flush=True)
```

The `or ''` fallback guards against an empty `delta.content`. The type that marks the summary is `compaction_delta`.